**What does `organization_installation_preference_inherited` tell me?**

*Some of our Claude Enterprise plugins show `true` and others `false`, although they have the same install preference. Confused!*

In the Plugins API, the field says where an organization-owned plugin's organization-wide preference comes from. With `true`, the plugin has no organization-wide installation setting of its own and inherits its marketplace's default, including later changes. With `false`, the plugin holds its own setting. Writing the `organization` target flips the field to `false` even when the value equals the default, and from then on the plugin ignores changes to that default. Two plugins that match today can therefore diverge later. To resume inheritance, remove the setting with a `write:plugins` key:

```
DELETE /v1/organizations/plugins/{plugin_id}/installation_settings/organization
```

Group settings are unaffected by the removal.